An owner's switch restores one Claude Code surface and has no effect on another. At `claude.ai/admin-settings/claude-code` (the Claude Code page under **Organization settings**), the owner can allow local sessions in Claude Code Desktop, which begins disabled. Enabling Claude Code on the web, by contrast, still leaves members unable to open new sessions. Command-line use is protected by the organization's key, down to the message content. All three behaviors come from customer-managed encryption keys (CMEK) on Claude Enterprise.